**Sandbox auto-allow fix in Claude Code 2.1.116**

Sandbox auto-allow in Claude Code received a security fix in version 2.1.116. It no longer bypasses the dangerous-path safety check, which applies to `rm` and `rmdir` commands aimed at `/`, `$HOME` or other critical system directories. Before the fix, auto-allow in the sandbox could skip that check.